# Setup checklist before writing Sign in with Claude code

Four preparations come before the first line of login code. They apply to an app that lets users sign in with their Claude account and that authenticates to `auth.claude.com` with a client assertion.

**1. Accept the release status.** Signing in with Claude is a Beta Service. That means prerelease software, provided under your agreement with Anthropic (the Commercial Terms of Service, for example) and the Service Specific Terms. Endpoints, parameters, and behavior can change while the beta lasts, and the service might not be suitable for production use.

**2. Register the app.** Setting up your sign-in app gives you its client ID. Copy the ID from platform.claude.com. It has this shape:

```python
CLIENT_ID = "clid_01ABcDeFgHiJkLmNoPqRsTuV"
```

**3. Match the audience.** A client assertion is a short-lived JSON Web Token (JWT), and your identity provider issues it. Open your app's **Client authentication** tab and read the **Expected audience**. The JWT's `aud` claim has to be that value.

**4. Point the back end at the JWT.** Put the path of the file that holds the token in the `CLIENT_ASSERTION_FILE` environment variable. This Python function loads it:

```python
import os
from pathlib import Path


def client_assertion() -> str:
    return Path(os.environ["CLIENT_ASSERTION_FILE"]).read_text().strip()
```

The file rotates, so call the function each time you need an assertion, and don't save its result at startup.

Steps 3 and 4 are specific to client assertions. A public client has no assertion and omits the function, and an app with a client secret sends `client_secret` instead.